An operator notices that a long-running Claude Managed Agents session costs more than expected and wants to limit it. Whether that is possible depends on how the session began. A session that started with a cap can have the cap adjusted, while one that started without a cap cannot receive one. Anyone who might want a limit at some point should therefore set one up front, knowing that it can be altered or dropped afterward. The creation parameter for this is `budget`.